**We haven't deployed a recommended control yet and won't this quarter. Which attestation value should I pick in claude.ai Security posture?**

Rule out Completed (`completed`), since it is the only value stating that the control is in place. The other two both record that the control is not in place:

- Failed (`control_failed`) says that and nothing more.
- Accepted risk (`accepted_risk`) adds that your organization accepts the risk.

Your choice depends on whether the organization has decided to accept the risk. It also affects the result shown. A control attested as Failed is rated `failed`, whereas an accepted risk in effect makes an automatic or manual control count as `passed`, although the control is still missing.